**Our tools are slow, so I've been scheduling replies to programmatic tool calls against the `expires_at` value in the paused Claude API response. That's the deadline, right?**

No, `expires_at` is the wrong clock to watch. In programmatic tool calling, code written by Claude runs in a code execution container and waits while your application produces a tool result. That code gives up waiting after about 4 minutes. The `expires_at` timestamp on the paused response falls later than that timeout, so a reply sent just before `expires_at` can arrive after the call has already timed out.

Send each result as soon as you have it. If your tools take long enough to approach the 4-minute mark, consider making their execution faster.